**With the example allowlist in Claude's SDK browser toolset, would `www.iana.org` pass? What about `notexample.com` or a blank tab?**

`www.iana.org` passes, `notexample.com` fails, and `about:blank` passes. The example check for the browser toolset (beta in the Python and TypeScript SDKs) lists `example.com` and `iana.org`. A host matches when it equals a listed name or ends with a dot plus that name:

```python
ALLOWED_HOSTS = ("example.com", "iana.org")
host = parts.hostname or ""
listed = any(host == name or host.endswith(f".{name}") for name in ALLOWED_HOSTS)
return parts.scheme in ("http", "https") and listed
```

The scheme must be `http` or `https`. The single exception is `about:blank`, compared case-insensitively before any parsing. In Python, `parts` comes from `urlsplit`, and a `ValueError` there makes the check return `False`. TypeScript parses with `URL.parse`. Treat all of it as an illustration, since it isn't a production policy.